When moving a Claude integration to Amazon Bedrock's `bedrock-runtime` endpoint, look beyond the calls that create messages, since some surrounding API calls will have no support. Ordinary Messages API requests work. The unavailable API endpoints to search your code for are Admin, Compliance, Message Batches, Models, and Usage and Cost.